**One function per endpoint in a sales assistant**

A script generates a Claude tool for each of the 300 operations in a company's customer-relationship system. The developer wants Claude's arguments checked against each definition and plans to send the whole set with every request to Claude Sonnet 5.6.

Strict tool use is the fitting feature: setting `strict: true` on a tool holds its inputs to its schema. It has a ceiling, though. A request to Claude Opus 5.6 or Claude Sonnet 5.6 can have up to 256 strict tools, so 300 is 44 too many.

The generator can send only the operations relevant to the current task, or merge similar ones into a single tool with an `enum` parameter that selects the action. Each strict schema also needs `additionalProperties: false` on every object, and on these two models a non-JSON-Schema keyword such as `nullable` returns a 400.